Shipping a Claude-powered product "in hours rather than weeks" is possible for a user of Bubble, the no-code AI app development platform, by one company leader's account. The steps named were connecting to the Anthropic API, designing a full conversational UI, and shipping the product. The claim comes from Theo Goldberg, Bubble's Partnerships Lead.